# Troubleshooting: gateway models are missing from the Claude Code `/model` picker

**Symptom.** Claude Code is connected to your organization's LLM gateway, the proxy in front of the model provider, but `/model` doesn't list the models that the gateway serves.

**Check 1: is discovery on?** Gateway model discovery is the feature that asks the gateway for its model list. Enable it by setting `CLAUDE_CODE_ENABLE_GATEWAY_MODEL_DISCOVERY=1` in your shell. To keep it across sessions, save it in `~/.claude/settings.json`:

```json
{
  "env": {
    "CLAUDE_CODE_ENABLE_GATEWAY_MODEL_DISCOVERY": "1"
  }
}
```

The query to the gateway happens when Claude Code starts up.

**Check 2: did the request succeed?** Launch `claude --debug`, open `~/.claude/debug/<session-id>.txt`, and search for `[gatewayDiscovery]`. A `404`, a timeout or a redirect is recorded there. On the first successful discovery, the log states how many models were cached. After that, Claude Code logs the count again only when the gateway's list changes, so a later session without a new count doesn't by itself mean that discovery broke.

**Check 3: do the model IDs match the filter?** Discovery adds only IDs containing `claude` or `anthropic`. A gateway model whose name has neither string is left out of the picker, and you add it as a custom model option.

**Check 4: is a `modelPicker` lineup in effect?** When a `modelPicker` lineup replaces the picker's built-in options, Claude Code doesn't add the discovered IDs, even those that pass the name filter.